The Claude for Legal dashboard template, part of Anthropic's claude-for-legal repository, caps the number of charts on a dashboard. One or two are allowed, and never more than two. The template says to pick the chart that shows the shape, and it explains the limit this way: "A dashboard with five charts is a report, and reports are harder to read than the table."